**Getting and storing a token for a new MCP tunnel host**

Each Docker Compose host that joins an existing Claude Enterprise MCP tunnel needs a connect token carrying that host's name, and the person to ask is an Owner or Primary Owner. In the deployment directory, read the token with `read -rs TOKEN`, then pipe it into a file with owner and group `65532` and mode `0400`:

```bash
printf %s "$TOKEN" |
  sudo install -m 0400 -o 65532 -g 65532 /dev/stdin data/connect-token
```

The destination path is `data/connect-token`.